A support engineer, Dalia, wants her app's "About" panel to show which Claude Code version is doing the work before the user sends anything. Her current trick is to send a dummy prompt first.

With the TypeScript Agent SDK she can read `claude_code_version` from `initializationResult()`. It holds the Claude Code version of the process that runs the session's turns. The value matches the one in the `SDKSystemMessage` init message, but it is available before the first turn.

```typescript
// q is the Query returned by query()
const { claude_code_version } = await q.initializationResult();
```

The field requires Agent SDK v0.3.296 or later, which bundles Claude Code v2.1.296. If it comes back `undefined` and the app sets `pathToClaudeCodeExecutable`, the option that names a separately installed `claude` binary, Dalia should point that path at Claude Code v2.1.296 or later.